**The synthesize-research skill: an overview**

The product-management plugin in Anthropic's GitHub repository anthropics/knowledge-work-plugins includes a skill named synthesize-research. Its job is to take user research from interviews, surveys and feedback and turn it into structured insights and recommendations. A user calls it as a slash command and supplies a research topic or question as the argument:

```
/synthesize-research $ARGUMENTS
```

The skill's description names three situations it is meant for. In the first, someone has a pile of interview notes, survey responses or support tickets and must make sense of them. In the second, someone needs to extract themes and rank findings by frequency and impact. In the third, someone wants raw feedback converted into roadmap recommendations.

Work proceeds through five steps. Claude is told first to gather research inputs, then to process the research, then to identify themes and patterns, then to generate the synthesis, and finally to review and extend the result with the user.

The fourth step yields the written document, which has six sections. Research Overview records the methodology, the research questions and the timeframe in which the research was conducted. Key Findings follows. User Segments / Personas appears if the research reveals distinct segments of users. Opportunity Areas and Recommendations come next, and Open Questions closes the document by covering what the research did not answer.